**New to Claude Tag here. I have connectors on my own claude.ai account. If I tag Claude in a Slack channel, does it automatically start using them?**

It won't do that automatically. A shared channel session uses only the Claude Tag connectors an admin applied, and those hold service-account credentials. The connectors on your claude.ai account aren't part of it. If you hand Claude a task that needs something only your connectors can reach, Claude can use your connector for that portion of the work, and it asks you before it starts. After you allow it, that work runs with your permissions and is recorded under your name. Claude uses your connectors only for your own tasks.